**`grade_by_model(test_case, output)`**

`grade_by_model` is the Python model grader function in Claude Academy's Claude with Amazon Bedrock course; a model grader has an AI model assess another output. It begins by building an evaluation prompt that casts the model as an expert code reviewer, inserts `test_case["task"]` as the task and `output` as the solution, and requests a JSON object with four fields.

```python
def grade_by_model(test_case, output):
    # Create evaluation prompt
    eval_prompt = f"""
    You are an expert code reviewer. Evaluate this AI-generated solution.
    
    Task: {test_case["task"]}
    Solution: {output}
    
    Provide your evaluation as a structured JSON object with:
    - "strengths": An array of 1-3 key strengths
    - "weaknesses": An array of 1-3 key areas for improvement  
    - "reasoning": A concise explanation of your assessment
    - "score": A number between 1-10
    """
```